**Small edits that invalidate thinking**

A developer rewords a tool description by a single word, swaps the order of two old messages, or tidies the text that sits ahead of a thinking block within the same message. On Claude API models with preserved thinking, including Claude Sonnet 5.6 and Claude Fable 5.1, each edit makes the thinking that already follows it invalid. So does adding, removing, or rewriting an earlier message of any role. The mechanism that registers these edits is the prefix check.